"Hallucinating" is the term for what happens when Claude, Anthropic's AI assistant, produces a response that is incorrect or misleading. It occurs occasionally, and it arises while Claude is attempting to be a helpful assistant. A hallucinated answer can read as though it were right while being very mistaken. For that reason, Anthropic advises users not to treat Claude as a singular source of truth.